**Q: Is there a way to pull my org's Messages API usage over time from the Claude API itself?**

Yes. The Claude API beta reference lists an endpoint named Get Messages Usage Report for this purpose:

```
GET /v1/organizations/usage_report/messages
```

It returns a report of your organization's Messages API usage, aggregated into time buckets, meaning the usage comes back grouped by time period. The endpoint is marked [Legacy] in the reference, so keep that label in mind before you build on it. It sits next to a sibling path, `/v1/organizations/usage_report/claude_code`, which covers Claude Code users. The `messages` path is the one for Messages API usage.